`thread` is a Claude Tag reply mode that claude.ai labels **Start a thread session for every top-level message**. It's stored in a channel's `reply_mode` setting:

```json
{"type": "thread"}
```

Under it, Claude starts a session in a thread beneath each new top-level message from a workspace member, although some messages don't start one. The mode might not be available to an organization, and it's never available in a code channel (one started from another channel). The Claude Tag API is in beta for Claude Enterprise organizations only.